**What are my options for getting each new EFS list version?**

*I remember being told that the eligibility list for Enterprise Frontier Safeguards (EFS) could be exported from the Claude Console. How do we keep our copy current?*

The Claude Console has no download for the eligibility list. There are two routes. The first is to download it with the API; make sure you use the latest version of the client SDK or the `ant` CLI, because the samples for the list and for marking customers need it. The second is for teams that can't use the API: ask your Anthropic account team for the list and for each new version. They send each one as a CSV file together with that version's ID.